For an onboarding guide at a ride-scheduling startup, a developer is sorting security and reporting activities into "passes through our checker" and "doesn't". She first sorts by product name, which gives wrong answers.

The checker is an AI security server for Inference hooks, the Claude Enterprise feature that allows or denies governed requests before inference. For these two features, the line falls between model calls that Anthropic makes for the organization and things a user does.

Not governed, and not sent to the endpoint: the hosted scans that Claude Security (scans are in beta) runs on connected repositories, and the model calls Anthropic makes to build smart reports. The startup sees their results but not their transcripts.

Governed: a session a user opens to fix a finding, the Claude Security plugin in Claude Code, and what a user types or uploads when creating a smart report.